**The sandbox for Code sessions in Claude Desktop on 3P**

The sandbox is what carries the folder and network limits to shell commands in Code sessions in Claude Desktop on third-party (3P), where Code is the embedded Claude Code interface. It doesn't run everywhere. Shell commands run unsandboxed on Windows devices, and on some other machines and configurations too, so administrators should check where the sandbox runs. Linux devices and Linux SSH hosts need preparation: two packages have to be checked and installed.